Northwind Media Network's sample "Ad Creative Acceptance Policy", part of the content moderation example in Anthropic's claude-cookbooks repository, is arranged as numbered clauses under five headings. They are "1. Restricted categories", "2. Claims & substantiation", "3. Creative quality", "4. Audience safety" and "5. Regional & channel requirements". Each clause carries a two-part number, so 1.1 covers alcohol, 3.1 covers text overlay and 5.2 covers the email channel.